A folder is filling up with `dashboard-1.html`, `dashboard-2.html` and `dashboard-3.html`. The developer of a warranty-claims chatbot has been saving a fresh dashboard after each round of a Claude hillclimb, the loop that tests prompt changes against an eval set. Teammates keep opening old copies, and one mistook a half-finished round for a final score.

For custom pages built beyond the builder's `report.html`, the default is one file, rebuilt in place after each step or round finishes. No new file is created per step, so the team has a single page to open. A round that is still running is labelled in the form `N/M cases`, for example `18/40 cases`, which marks its numbers as partial. Anything long on the page is collapsed by default, so a lengthy diff stays folded until someone expands it.